**Background service failing on every start on Windows**

Repeated `exited before it became reachable` failures on Windows had a specific cause in Claude Code versions before v2.1.257: a leftover lock file. It was stale either because it predated the machine's last boot or because the process ID stored in it now identified some other process. The failures continued until the user removed the file by hand. Claude Code v2.1.257 began replacing such a lock when starting the background service behind agent view's background sessions (research preview). The file is `~/.claude/daemon.lock`.